The Zoom Video SDK Flutter wrapper is used in a four-step pattern, as set out by the video-sdk skill of the partner-built Zoom plugin in Anthropic's knowledge-work-plugins repository. Step one is to resolve the helper or session object. Step two invokes an async method. In step three the app processes the event callback and the state transitions. Finally, the UI or store is updated from the event payload.